**Q: Two options for dialing Claude's effort up or down inside one conversation: edit the request's top-level effort, or add a special system message. Which one would you pick?**

Pick the system message. That approach is per-message effort, a beta feature of the Claude Messages API on select models, enabled with the `mid-conversation-output-config-2026-07-01` beta header. It sets a new level for later turns and leaves everything before it unchanged, so the cached prefix still matches.

Editing the top-level `output_config.effort` between requests has two drawbacks. It can invalidate all or part of the prompt cache. On Claude Fable 5.1, it also steers the model less reliably: the earlier replies were written at the previous level, and Claude Fable 5.1 tends to stay consistent with them.